A florist's ordering assistant silently skips any bouquet request whose streamed arguments fail to parse. Claude never learns that nothing was booked.

The assistant uses fine-grained tool streaming on the Claude API (`eager_input_streaming` set to `true`), so a call's accumulated input can be invalid or incomplete JSON. Such a call cannot be run. The application should instead tell Claude about the failure by returning a `tool_result` content block with `is_error` set to `true`. Its `content` can carry the raw text inside a serialized `{"INVALID_JSON": "<the unparseable input you received>"}` object.

One kind of call is treated differently. A strict tool call can end with its block still open and its input cut short. That call receives no error report at all, and the application leaves it out of the next request. A strict tool should run only when the stop reason is `tool_use`.